**Field-level generics in Java schema classes**

A generic field in a schema class keeps its type argument, because Java stores generic type information for fields in the class's metadata. The Claude Java SDK can therefore derive a structured outputs JSON schema from the `books` field below, where `Book` is another class:

```java
static class BookList {
    public List<Book> books;
}
```

Other scopes are subject to generic type erasure. A local variable declared as `List<Book>` has the same type in source code, but no valid JSON schema can be derived from it.